**`bucket_name` in Create External Storage**

`bucket_name` is the field of `provider_config` that names the bucket in the Claude API's beta Create External Storage method (`anthropic-beta: efs-2026-10-01`). It holds the bare name, with no `s3://` or `gs://` prefix. For Amazon S3 and Google Cloud Storage alike, the name is 3 to 63 lower-case letters, digits and hyphens, and it starts and ends with a letter or digit. Google Cloud Storage names have two extra limits: they can't start with `goog` and can't contain `google`.

```json
"bucket_name": "acme-safety-retention"
```